Which switch away from the deprecated Claude Opus 4.5 would raise the base price per million tokens? The starting point is $5 for input and $25 for output. Claude Opus 5.6 charges $4 and $20, Claude Sonnet 5.6 charges $2 and $10, and Claude Haiku 5.5 starts from $0.10 and $0.50, so all three are lower. Within the current lineup, the rate goes up in one case: Claude Fable 5.2, at $8 and $40.